**Several departments want Claude Enterprise next. Who goes first, and what do we do for each one?**

Give priority to teams that have both a strong use case fit and willing champions, meaning enthusiastic early adopters who will help colleagues take up Claude. Anthropic's administrator guide then suggests the same routine for every new team. Begin with a brief needs assessment to find the team's high-value workflows. Provision seats, including Claude Code when the team is made up of developers, and deliver onboarding tailored to that team. Then appoint a local champion, whose job is to drive adoption and share the team's early wins across the organization.